The Verification Portal's sidebar ends with the name of the Anthropic organization you're currently signed in to, and clicking that name lets you select a different one. Look at it before you link a cloud account. After linking, moving the account to another organization isn't something you can do yourself.